**Checklist: estimating a year of Claude Haiku 5.5 usage**

A team planning a product-review tagger on Claude Haiku 5.5 (`claude-haiku-5-5`) can work through these items before writing its estimate.

- [ ] **Fix the planning window.** The model was released on October 7, 2026. Retirement will come no sooner than October 7, 2027, which is the earliest possible date and not a scheduled shutdown.
- [ ] **Name the platform.** Claude Haiku 5.5 has seven. The Claude API and Microsoft Foundry are two of them, and both use the ID `claude-haiku-5-5`. The other five are on AWS and Google Cloud.
- [ ] **Recount tokens.** Claude Haiku 5.5 uses the newer tokenizer shared with Claude 4.7 and later models. Identical text counts as approximately 30 percent more tokens than it did on Claude Haiku 4.5, so counts from that model will run low.
- [ ] **Test the prompt against the caching minimum.** Prompt caching on Claude Haiku 5.5 needs a prompt of 512 tokens or more. Assume cache savings only if the new count reaches that number.
- [ ] **Apply the correct price tier.** For prompts up to 100,000 tokens, Claude Haiku 5.5 charges $0.10 per million tokens (MTok) of input and $0.01 / MTok for cache reads. Over 100,000 tokens, those become $0.50 and $0.05. Other models price cache reads differently.
- [ ] **Record the `effort` level.** This parameter controls how deeply Claude Haiku 5.5 thinks, and its default on the Claude API is `medium`. Write down the level used in trials so that the measurements match production.